An existing DLP scanner can decide inline whether a prompt proceeds to Claude. Anthropic posts the transcript to an HTTPS service run by the Claude Enterprise organization or its security vendor, the service hands it to the scanner, and prompts found to hold regulated or classified material get a deny verdict. Of all the uses of Inference hooks, this data loss prevention pattern is deployed most often.